The two-stream form of `srt-proxy`, `--decider-in` with `--decider-out`, connects the standalone proxy of Anthropic's Sandbox Runtime (srt) to its decider, the process that rules on requests. Under Node this form fails at start when given pipes, whether anonymous or named, with exit code 2 and this error:

```
decider unavailable: write error: read ENOTCONN
```

The fix is to hand Node a socket pair, or to use the single-descriptor `--decider-fd` form. Bun and the compiled binary accept pipes in either form.